`AnthropicFoundry` is the client class in the `anthropic` Python SDK for calling Claude in Microsoft Foundry. For API key authentication, construct it with `api_key` and `resource` (your Foundry resource name), then call `client.messages.create`. The `model` argument is the deployment name; here it is `claude-opus-5-6`, the default name for a Claude Opus 5.6 deployment.

```python
import os
from anthropic import AnthropicFoundry

client = AnthropicFoundry(
    api_key=os.environ.get("ANTHROPIC_FOUNDRY_API_KEY"),
    resource="example-resource",
)

message = client.messages.create(
    model="claude-opus-5-6",
    max_tokens=1024,
    messages=[{"role": "user", "content": "Hello!"}],
)
print(message.content)
```